Switching a game studio's bug-report classifier to a smaller Claude model cut its response time, but the eval score slipped from 91 to 88. The QA lead has to decide whether the faster version qualifies.

For a Claude API latency change that can alter answers, the default quality bar is no worse than today on the project's eval, within normal run-to-run noise. If three points exceeds that noise, the change fails under the default. The lead can instead allow a quality drop, and then a floor applies: a number the lead gives, or the eval's passing score when no number is given. With a stated floor of 85, the smaller model stays in consideration, its score and time are reported beside today's, and the lead picks what to apply. A project without an eval cannot check any of this, so its timings are labeled "quality not checked".